The value `agent-memory-2026-07-22` is always present in the `anthropic-beta` header when the Anthropic Terraform provider retrieves a memory store through its data source. Two other things contribute to that header: the `betas` set on the provider itself, and any extra values listed for this particular lookup. Those extra values go in the optional `betas` argument, a list of strings, of the `anthropic_beta_memory_store` data source.